# FAQ: posting Anthropic Terraform provider plans to pull requests

Many teams run `terraform plan` in CI and post the output as a pull-request comment. These answers cover what reviewers see when the configuration uses the Anthropic Terraform provider, which is in beta.

**Will reviewers be able to read my agent's system prompt?**

Yes. Plan output shows the same values that Terraform keeps in state, its plain-text record of everything you configure, and those values reach pull-request comments and CI logs. For Managed Agents resources, state contains agent system prompts, custom tool schemas, memory content, and skill files whose text is written inline as `content`.

**Can I fix that by marking the value sensitive?**

Only halfway. A sensitive value disappears from plan output, but Terraform still writes it to state.

**Do member details ever show up?**

They do if the configuration reads the `anthropic_organization_user` or `anthropic_organization_users` data source. State then holds members' names, emails, and roles.

**Is any Managed Agents value kept out of both places?**

Two kinds are: vault credential secrets and a deployment's GitHub repository token. Both use write-only arguments, meaning that Terraform passes the value to the API and never records it in state or in a plan. On an `anthropic_beta_vault_credential`, the secret arguments, such as `token_wo` and `secret_value_wo`, work this way.

**How should I declare the variable that feeds a write-only argument?**

Set `ephemeral = true` on it:

```hcl
variable "mcp_token" {
  type      = string
  ephemeral = true
}
```

Pass `var.mcp_token` to the write-only argument, for example `token_wo`.